**We're expanding to Bedrock and Google Cloud. Where we run Claude today, a bad user profile ID fails right away. Should I expect identical behavior?**

Don't count on it, because the checks differ by platform. Some platforms that offer Claude check the user profile ID, which ties a request to an end customer, on every request. Amazon Bedrock and Claude Models on Google Cloud (Google managed) can return a successful response without confirming that the ID matches one of your user profiles. They do reject a malformed ID with a `400` (on Bedrock, for requests that can carry an ID), and they can refuse requests for a profile with an open restriction or ban. On those two, send only IDs of profiles you created, from accounts and projects you linked.